A teaching assistant for a university programming course is preparing a handout on guard rules for coding with Claude. He needs one short, real configuration whose settings students can read line by line.

The example rule `warn-console-log` from the hookify plugin suits this. It is the file `plugins/hookify/examples/console-log-warning.local.md` in the GitHub repository anthropics/claude-plugins-official. A hookify rule is a markdown file that opens with YAML frontmatter, a block of settings between two `---` lines. This one has five fields:

```yaml
---
name: warn-console-log
enabled: true
event: file
pattern: console\.log\(
action: warn
---
```

Taken in order, `name` is `warn-console-log`, `enabled` is `true`, and `event` is `file`. The `pattern` field holds the regex `console\.log\(`, and `action` is `warn`. Below the closing `---` comes the message that hookify shows when the pattern matches.